**Q: The fake Acme Insurance manual in Claude Cookbooks covers denials and fraud handling too, right?**

Yes. The sample manual at `cost_optimization/assets/policy_manual.md` in anthropics/claude-cookbooks includes made-up sections on the claim denial procedure, on appeals and on partial denials, where only part of a claim is excluded. Its fraud material has a point-based indicator scoring rubric, in which a score of 6 or higher requires referral to SIU, the group that reviews suspected fraud. Further parts list mandatory SIU referral triggers that apply regardless of score, set out SIU handling rules, and describe Examination Under Oath, a formal, sworn examination of the insured. The manual also covers coordination with the National Insurance Crime Bureau and law enforcement. All of it is invented content for the fictional Acme Insurance.